**Retrying a refused request from a different workspace**

A refusal received in one Claude Platform workspace should be retried from that same workspace if the retry is to redeem its credit token. The token comes from fallback credit (beta header `fallback-credit-2026-07-01`), which avoids paying twice to cache a conversation that moves to a fallback model. If workspace A gets the refusal and workspace B sends the retry, moving the retry back to workspace A is the correction. The cross-workspace attempt fails with a 400 `invalid_request_error` reading:

```text
fallback_credit_token: does not belong to this workspace
```